Expected answers can undermine an evaluation of a Claude application in two ways. They may sit somewhere the tested system can reach, or they may have been produced by one of the very models the eval is comparing. In either situation the scores are likely to be actively misleading, which is worse than being merely noisy. An auditor reports these near the top of the findings, in the high-severity group, under the names reachable ground truth and gold derived from a model under comparison.